**Office hours: new rules for a running Claude Managed Agents session**

*Developer:* My support agent is mid-session in Managed Agents, and I have just decided that it should stop offering phone callbacks. Can I edit the agent's `system` field?

*Instructor:* No, that field cannot change during a session. Send a `system.message` event, which is how Managed Agents delivers a mid-conversation system message.

*Developer:* Will I have to repeat it every turn?

*Instructor:* One event is enough. It applies to the turn where you send it and to all the turns after it.

*Developer:* The agent runs on Claude Opus 4.8 through the Claude API. Is that covered?

*Instructor:* It is. The feature is limited to select models. On the Claude API, and equally on Claude Models on Google Cloud (Anthropic managed), Managed Agents and the Messages API share one list: Claude Opus 4.8, Claude Opus 5, Claude Opus 5.5, Claude Opus 5.6, Claude Sonnet 5.5, Claude Sonnet 5.6, Claude Haiku 5.5, Claude Fable 5, Claude Fable 5.1, Claude Fable 5.2, Claude Mythos 5, Claude Mythos 5.1 and Claude Mythos 5.2.

*Developer:* Could I use a system message to hand over a forum thread that my search tool found?

*Instructor:* Don't. Claude Opus 4.8, like the other supported models, takes system content as the operator's instructions and acts on it. Web content, retrieved documents and raw tool output would inherit that authority. Such data belongs in `tool_result` blocks, and your defenses against jailbreaks and prompt injection still apply.

*Developer:* What is the feature's data handling status?

*Instructor:* It is eligible for zero data retention, subject to restrictions for Covered Models, and for HIPAA readiness.